Having AWS credentials in the environment is not enough to make Claude Code use Claude Platform on AWS, since the provider requires an explicit opt-in through `CLAUDE_CODE_USE_ANTHROPIC_AWS=1`. Even after opting in, Claude Code's provider routing ranks Microsoft Foundry and Amazon Bedrock ahead of it. If requests go to one of those two providers instead, look for `CLAUDE_CODE_USE_FOUNDRY` or `CLAUDE_CODE_USE_BEDROCK` and unset whichever is present.